**Can I give a Claude Files API upload a time limit from PHP? What values are allowed?**

Yes. Pass `expiresInSeconds` to `$client->files->upload()` in the Anthropic PHP SDK. The value is a whole number of seconds from 3,600 (1 hour) to 7,776,000 (90 days), and the count starts at the upload.

```php
use Anthropic\Core\FileParam;

$file = $client->files->upload(
    file: FileParam::fromString($content, 'report.txt', contentType: 'text/plain'),
    expiresInSeconds: 3600,
);
```

That example uses the shortest permitted lifetime. Ten minutes (600 seconds) falls below the range, and anything longer than 90 days falls above it. The parameter is a duration, so you don't supply a date or timestamp. The Files API is out of beta, and `$client->files` with no beta header requires SDK 0.43.0 or later.